**Q: Can someone show a minimal Python script that sends one message to Claude Opus 5.6 on Claude Models on Google Cloud (Google managed)?**

Install the Anthropic SDK with `pip install -U "anthropic[vertex]"`, then run:

```python
from anthropic import AnthropicVertex

client = AnthropicVertex(project_id="MY_PROJECT_ID", region="global")

message = client.messages.create(
    model="claude-opus-5-6",
    max_tokens=1024,
    messages=[{"role": "user", "content": "Hey Claude!"}],
)
print(message)
```

Swap `MY_PROJECT_ID` for your Google Cloud project ID. The value `region="global"` selects the global endpoint. Authentication comes from Application Default Credentials, which might require running `gcloud auth application-default login`. For Claude Opus 5.6, the project also needs data sharing turned on or zero data retention approved for that model, or the call fails with a 403 error.